An install count of 195,067 appeared on the claude.com marketplace page of a plugin for Claude Code. The plugin in question examines a project's structure, dependencies and patterns, then suggests automations in five categories without modifying any of the user's files. Its name is Claude Code Setup, and 195,067 is the figure that its listing displayed under "Installs".